# Review notes: a Claude Code hook that answers "allow" to everything it doesn't reject

**The proposal.** A developer wants Claude Code to run Bash commands freely except for a handful. The plan is a `PreToolUse` hook, a shell command that evaluates each tool call before the permission prompt, kept in a settings file. It rejects the listed commands and returns `"allow"` for all others. The developer often works in auto mode, where a classifier reviews actions instead of the user.

**Comment 1: the blanket `"allow"` overrides the classifier.** In auto mode, a `PreToolUse` hook from a settings file or a plugin's `hooks/hooks.json` can approve a call that the classifier would block. If an `rm -rf` command isn't on the reject list, the hook's `"allow"` means it can run without the classifier's approval. When auto mode should judge the calls the hook doesn't deny, the hook needs to exit 0 with no output.

**Comment 2: the hook doesn't need to approve anything.** To run every Bash command without prompts apart from a few blocked ones, add `"Bash"` to the allow list and let the hook only reject:

```json
{
  "permissions": {
    "allow": ["Bash"]
  }
}
```

A hook that exits with code 2 stops the call before rules are evaluated, so its rejections hold despite this allow rule.

**Comment 3: `"allow"` was never absolute.** Deny rules still block and ask rules still prompt whatever the hook returns, so existing rules for particular commands stay in force.